A technical writer is preparing a tutorial tool that asks a customer which bank account to use. His draft saves the half-finished work in a variable in memory and expects it to be there when the answer arrives.

That assumption conflicts with Model Context Protocol (MCP) proposal SEP-2322, Multi Round-Trip Requests (created 2026-02-03, status Final). Under it, examples and SDKs need to support the new style of elicitation, the mechanism by which a server asks the user for information. Two tool calls are involved: the original, and a retry carrying the client's answers in `inputResponses`. Tool code cannot assume the same process handles both.

His tutorial should have the tool read `inputResponses` from the incoming request, along with any `requestState`, the state the server passes back through the client and must validate. The current MCP specification is authoritative where it differs from the proposal.